**How is Anthropic's "The founder's playbook" organized?**

Around four stages. "The founder's playbook: Building an AI-native startup," which Anthropic published on May 14, 2026, takes the four core stages of the startup lifecycle and remaps them for what is possible in 2026. Those stages, in order, are Idea, MVP, Launch, and Scale. Each stage is treated in the same four respects: its goals, its exit criteria, its common failure modes, and the AI-powered exercises that work at that point. A founder at the Launch stage, for example, would find the goals and exit criteria for Launch alongside the ways that stage commonly goes wrong.